Syllabi, papers, past outlines, old exams, graded essays and sets of MBE (Multistate Bar Examination) questions are the materials that the Law Student plugin takes in from a student. It also asks about the student personally: which classes they have, which bar jurisdiction applies, and whether their learning style is drill-me or explain-to-me. On the plugin's Claude marketplace listing, the skill that combines this about-you interview with the materials intake is `cold-start-interview`.